A meeting-notes product logs every 400 error from Claude Platform as "bad input". After the team routed a customer to a new workspace, well-formed requests began landing in that log with no clear reason.

The new workspace has Enterprise Frontier Safeguards (EFS) on, and in such a workspace Anthropic can refuse a request with a 400 approval error. The way to recognize one is to read `error.details.error_code`, which holds one of three values:

* `storage_not_approved`
* `human_review_exemption_not_approved`
* `access_transparency_not_approved`

Logging that field separates approval refusals from other 400 errors. The team should also record which workspace the request went through, because the workspace without EFS can return `access_transparency_not_approved` too. Seeing that code does not prove that EFS was on, and requests for customers without EFS have their own guidance to follow.